A developer with several candidate evals for a Claude-powered app can ask three questions of each before starting the edit-and-re-run loop called hill-climbing. Does the score truly depend on the mechanism being tuned? Do scores stay steady between runs even with only a few repetitions? Can the cause of a win be examined? The eval, or slice of cases, that does best on these offers the most signal per token and is the one to climb.